Kwame leads a platform team that already runs several MCP servers inside the company network, plus an engineering handbook and a set of development tools. Developers keep asking to use them from Claude Desktop, and Kwame would like to say yes without redesigning how the network is laid out.

An MCP Bundle (MCPB) is a common answer. It is a `.mcpb` zip archive holding a local MCP server and a `manifest.json`, and its server runs on the user's machine over stdio with access to internal resources. Organizations commonly build MCPBs as secure proxies to internal MCP servers, for internal documentation access, and to connect development tools while preserving their security architecture. Kwame's team can write a stdio server that proxies the internal servers, pack it with `mcpb pack`, and distribute the file internally.